# Look-alike cases: telling Security posture results apart

Several outcomes of the daily Claude Compliance API comparison, which checks stored Activity Feed attestation activities against Security posture endpoint results, differ by one field. "Set" below means an `action` of `attested`, `changed`, or `renewed`. A placeholder is a stand-in for what one source lacks.

**`failed` with a value, or without one.** A set `completed` activity created after your first run, on its first comparison, meets `attestation` `null` and `status` `failed` with a `current_value`. Flag it for review now, since the Security posture page may show a failing check as Passed. Other Look into verdicts normally wait until the next run that reads the organization shows them again. If `current_value` is `null` instead and the newest activity is absent or not `control_failed`, your store lacks a Failed attestation: apply the placeholder rules and act once when `status` leaves `failed`.

**`completed`, urgent or quiet.** Outside that immediate case, a set `completed` activity against a `null` `attestation` is Expected, provided `status` is neither `not_attested` nor `failed` with a `null` `current_value`. The response never shows it, so nothing is compared.

**`not_attested`, before or after the end date.** For a set `control_failed` activity with a `null` `attestation`, `failed` and any status from the automatic check are Expected. `not_attested` is Expected from `review_date` (UTC) on. Act once when `status` leaves `failed` from that date.

**Two placeholders.** A set `accepted_risk` activity with a `null` `attestation` and `status` `passed`, `matches_profile`, or `exceeds_baseline` is Expected and gets a placeholder. A set activity with a `null` `attestation` that fits no earlier row also gets one, but as a Look into: it was most likely cleared, so flag it for review once.